**Q: Our nurses are buried in patient messages every morning and honestly it's wearing everyone down. Does Anthropic say Claude can help with that sort of thing?**

It does, under the use case called care coordination and patient messaging triage on its healthcare solutions page. Triage here means sorting incoming messages by what they need. Anthropic's claim is that hundreds of patient messages a day can be sorted in seconds. The work is split three ways: Claude identifies urgent issues, drafts responses for routine questions, and routes the rest to the experts. For routine questions the word Anthropic uses is "drafts," and the remaining messages go on to the experts.